**I'm deep inside a Claude artifact with a screen reader. How do I back out?**

*I opened a deck from my conversation, ended up in a text box, and don't want to lose the panel.*

Press Escape repeatedly, because it moves you outward one step at a time. It first closes any open menu, pop-up, or dialog. Next it steps out of what you're working in, such as a text box on a slide or a comment box. Keep going until focus reaches the artifact panel. Your screen reader announces "Artifact panel" and the artifact's title, and the panel stays open. Stop there, since one more Escape closes it. Legacy artifacts, which have controls at the top for viewing code, copying, or downloading, don't offer this route out of their content.